**Which line runs first in a Ruby service that traces its startup call to Claude?**

Consider a service that sends a Claude API request through the Anthropic Ruby SDK right as it boots, and wants that request to be traced with OpenTelemetry. The tracing setup must then run even earlier in the boot sequence. The rule is tied to the earliest call that should be traced: whatever that call is, the tracer provider is registered ahead of it. In Ruby code this means executing the `OpenTelemetry::SDK.configure do |config| ... end` block before that first request.